Every request sent to measure whether a Claude API application got faster is charged like any other API call, so testing a speedup has a price. That price can be known approximately before anything runs. Pull the token counts from the application's existing logs, or read them from the code that builds its requests, then apply the Claude API's current prices. The result is the expected cost of the timed run, the number that `/claude-api latency-optimize` states when it asks permission to spend.